**Questions and answers for developers working in anthropics/claude-code-security-review**

This repository contains the Claude Code Security Reviewer, a GitHub Action that uses Claude to look for security vulnerabilities in code changes. Its README recommends the Claude Security plugin's GitHub Action instead of this action.

**Can the scanner run outside GitHub Actions?**
Yes, it can be run locally against a specific pull request. The README refers readers to the evaluation framework documentation, located at `claudecode/evals/README.md`. The `evals/` directory holds tooling for testing Claude Code on arbitrary PRs.

**How is the test suite run?**
Change into the repository directory with `cd claude-code-security-review`, then run all tests with `pytest claudecode -v`. The test suites are the `test_*.py` files inside `claudecode/`, next to modules such as `findings_filter.py`, which contains the false positive filtering logic.

**Where is custom configuration explained?**
The `docs/` folder covers it. The reviewer accepts custom scanning instructions as well as custom false positive filtering instructions, which adjust how low-impact or false-positive-prone findings are removed. The matching action inputs are `custom-security-scan-instructions` and `false-positive-filtering-instructions`. Each takes the path to a text file, and neither is required.

**Which license applies?**
The code is published under the MIT License. The `LICENSE` file in the repository gives the details.